Sofia saves meeting summaries for a housing association. One reply stopped early, she continued it, and the saved file began in the middle, with the opening paragraphs missing. Her code stored only the return value of the last call.

In a message thread, the Anthropic Ruby SDK's beta helper that keeps a conversation on the server, a reply can stop before it is complete when `resumption` is enabled with the `resumption-2026-10-08` beta. A call that resumes an earlier call's reply returns only the rest of the turn. The earlier content is in `thread.messages`.

```ruby
rest = thread.send_message   # only the remainder of the turn
history = thread.messages    # holds the earlier content
```

The same holds for tools: any tool calls from the earlier part of the turn that still need an answer are found in `thread.messages`, not in the value that the resuming call returns.